**Two `ant auth logout` forms after flagged message reads**

`ant auth logout` has two forms for ending the CLI sign-in used to read Safety Case flagged messages on Claude Platform (Safety Cases API, beta). If you have another CLI profile, log out of `flagged-messages` and then switch back to the profile you used before:

```bash
ant auth logout --profile flagged-messages
```

If `flagged-messages` is your only profile, use this instead:

```bash
ant auth logout --all
```

Run the fitting form once your reads are finished.